A manufacturer's IT team stores its keys in Azure Key Vault and wants one of them to protect the Claude Platform workspace behind its equipment-manual search tool. The developer assigned to the job asks which Azure values to collect.

Registering a customer-managed encryption key (CMEK) from Azure Key Vault takes three of them: the vault URI, the key name, and the vault's tenant ID. The Admin API accepts them in `provider_config` as `vault_uri`, `key_name`, and `tenant_id`, alongside the type `"azure"`. This Python SDK call, made with an `org:admin` access token, creates the external key:

```python
client = anthropic.Anthropic()

external_key = client.organization.external_keys.create(
    display_name="<friendly-name>",
    geo="us",
    provider_config={
        "type": "azure",
        "vault_uri": "https://<vault-name>.vault.azure.net/",
        "key_name": "<key-name>",
        "tenant_id": "<tenant-id>",
    },
)
```

Validation and attachment to the workspace follow, both using the returned `id`.